**Q: I just want to read what a Confluence page says, with no plans to edit it. There seem to be a lot of formats. Which should I ask for?**

Ask for `view`. The `confluence-api` skill reference in Anthropic's `claude-tag-plugins` repository calls it best for reading: it is rendered HTML with macros expanded and relative URLs. You request it with `?body-format=view` on a GET.

Confluence Cloud has four other read-only body formats. `export_view` is like `view` but has absolute URLs. `anonymous_export_view` is the export view as an anonymous user sees it. `styled_view` is the view with inline styles. `editor` is an internal editor format, and the reference says to avoid it.